# Self-test: binary quantization in Voyage AI embeddings

Voyage AI supplies embeddings (numeric vectors that capture meaning) that Claude applications can use for retrieval. Answer each question before reading the solution.

**1. What does quantization save, and where is it available?**
Converting 32-bit floats to 8-bit integers cuts storage, memory and costs by 4x, and converting them to 1-bit values cuts them by 32x. Only supported Voyage AI models allow it, through the `output_dtype` parameter.

**2. A 2048-dimensional embedding is requested with `output_dtype` set to `ubinary`. How long is the returned list?**
It has 256 entries. Both `binary` and `ubinary` pack single-bit values into 8-bit integers, so the list is 1/8 as long as the embedding's real dimension.

**3. Which bit does a value of exactly 0 receive?**
It receives 0. Values less than or equal to zero become 0, and only positive values become 1.

**4. Eight values quantize to 0, 1, 0, 0, 1, 1, 0, 1. What integer results?**
With the leftmost bit as the most significant, the byte is 01001101. Under `ubinary` it is the `uint8` value 77. Under `binary` it is the `int8` value -51, because the offset binary method computes 77 - 128.

**5. Try 0.02, -0.01, 0.05, 0.03, -0.04, 0, -0.02, -0.06.**
The bits are 10110000. That equals 128 + 32 + 16 = 176 for `ubinary`, and 176 - 128 = 48 for `binary`.

**6. Which integer type belongs to which option?**
`binary` uses signed `int8` with offset binary, and `ubinary` uses unsigned `uint8`.